**Q: Simple tagging job on Claude Opus 5.6 through Java. I'd like it to think less. Shrink the budget, or disable thinking?**

Neither will work. Thinking is always on for Claude Opus 5.6, Claude Sonnet 5.6 and Claude Opus 5.5, and these models return a 400 for a thinking budget (`budgetTokens`) and for `ThinkingConfigDisabled` at every effort level. Thinking depth is controlled by effort, which you set inside `OutputConfig`. The default on these three models is `medium`, so choose `LOW` to go below it:

```java
MessageCreateParams params = MessageCreateParams.builder()
    .model("claude-opus-5-6")
    .maxTokens(16000L)
    .outputConfig(OutputConfig.builder().effort(OutputConfig.Effort.LOW).build())
    .addUserMessage("Tag this ticket as bug, feature or question: the export button does nothing.")
    .build();
```

The example has no `.thinking(...)` call because none is needed. Sending `ThinkingConfigAdaptive` to these models is optional and has the same effect as leaving it out.